**Will leftover reasoning break or inflate a fallback request?**

Neither happens. Suppose Claude Sonnet 5.6 declines a request in a conversation that holds its reasoning, and `claude-sonnet-5` takes over. Claude Sonnet 5 can't read that reasoning, so it writes its answer without it. The Claude API discards the unreadable blocks, returns no error for them and leaves them off the bill. The pattern is general: the thinking blocks of a declining model are unreadable to all of its permitted fallback models.